**Is internet access in Managed Agents cloud sandboxes one global switch for my whole account? I have a research agent and a code-review agent with different needs.**

It is set on each environment. For cloud sandboxes in Claude Managed Agents (beta), which are the isolated Linux containers that `cloud` environments run on Anthropic-managed infrastructure, the network setting has two modes: `unrestricted` and `limited`.

Because the mode belongs to the environment, you can keep two environments with different settings, one on `unrestricted` and the other on `limited`, and use whichever suits each agent's work. When an agent's network calls behave differently from what you expect, look at the mode configured on the environment it is running in.